**The keys are public, the discovery document is not**

`discovery` mode needs an OIDC discovery document on the public internet, so it is the wrong fit when that document is absent or available only internally. As long as the JWKS (the identity provider's public key set) can be reached publicly, Claude Platform's Workload Identity Federation can fetch it directly. The registered `issuer_url` then receives no connection from Anthropic and is just string-matched against the JWT's `iss` claim. The mode to register is `explicit_url`:

```json
{ "type": "explicit_url", "url": "https://..." }
```